**Checking whether an MCP metadata prefix is available**

To tell whether a `_meta` key prefix is set aside for the Model Context Protocol (MCP) 2026-07-28, split the prefix at its dots and read the second label. In `com.example.mcp/` that label is `example`, so the prefix is not reserved even though `mcp` appears in third position. In `dev.mcp/` and `com.mcp.tools/` the second label is `mcp`, and in `io.modelcontextprotocol/` and `org.modelcontextprotocol.api/` it is `modelcontextprotocol`. Either word in second position makes the prefix a reserved prefix, for MCP use.